School districts are already connected to a live lesson-planning assistant and pay for the Claude usage that it generates. The developer needs to edit a setting today and fears that new districts will be locked out while someone checks the edit.

That lockout won't happen, because Anthropic invoices the developer's organization for API usage and it buys no prepaid credits. With this arrangement, invoiced billing, a change to a live Linked billing app (part of the Claude Platform OAuth beta) is stored in one of two ways in the Claude Console:

1. Clicking **Save changes**.
2. Uploading or removing a logo.

Neither is followed by a domain check, a confirmation or an Anthropic review. Without invoiced billing, a change sent to review puts **Who can link** back to **Test users only** until Anthropic approves it. Behavior can change during the beta.